A history teacher is hunting for two things in Evernote. One is a worksheet that she knows is in her revolutions notebook, tagged for exams, from last spring. The other is a note about why crowds turn violent, and she can't recall a single phrase from it.

The Evernote MCP server, which connects an Evernote account to AI tools and is listed in the Claude marketplace, offers a kind of search for each case. Keyword search uses Evernote's search grammar to filter by notebook, tag and date, which suits the worksheet because she knows where it lives, how it is labeled and roughly when she saved it. Semantic search, meaning search by meaning, surfaces notes by what they are about, even when the user can't remember the words used. That fits the second note. The plugin's tool list includes `search_notes` and `semantic_search`.